**Briefing: What the Founder's Playbook Covers and What It Takes from Y Combinator**

*Subject.* "The Founder's Playbook: Building an AI-Native Startup" is a guide from Anthropic, published on claude.com, that redraws the startup journey for 2026.

*Structure.* The guide is organized around four core stages: Idea, MVP, Launch and Scale. It takes up three questions about them. The first is how a stage looks once AI is core to technical and organizational development. The second is which tools suit each phase. The third is how founders using those tools are compressing their timelines.

*Outside testimony.* As a case in point, the playbook quotes Jared Friedman, a partner at Y Combinator (YC), who says that today's YC startups build their codebases with AI-generated code. His words are: "A year ago, they would have built their product from scratch—but now 95% of it is built by an AI." The 95% figure is Friedman's statement about YC startups, which the guide reports as his.

*Reach beyond YC.* Directly after the quotation, the playbook says that founders do not need to join a YC cohort to succeed. Its broader point concerns founders in 2026 in general, who, it says, treat AI as core technical and organizational infrastructure. The same pairing of technical and organizational appears in the guide's description of how it examines the four stages.